**Q: I'm on Windows and only have PowerShell 5.1. When Claude Code runs something like `some-command > out.txt`, what encoding does the file get?**

UTF-8. When the Claude Code PowerShell tool uses PowerShell 5.1, redirection with `>` and with `>>` writes UTF-8 files.

The PowerShell tool is the built-in tool, currently in preview, that lets Claude run PowerShell commands natively. On Windows, Claude Code looks for `pwsh.exe` (PowerShell 7 or later) and falls back to `powershell.exe` (PowerShell 5.1). A machine without PowerShell 7 therefore gets that fallback, and a file that Claude creates or appends to through either redirection operator in the tool is written as UTF-8.